A junior analyst hands her spreadsheet to a senior colleague, who asks within a minute which numbers were typed in by hand and which are calculated. She has no quick way to show him.

The 3-statement-model skill, part of the model-builder agent plugin in Anthropic's GitHub repository anthropics/financial-services, answers this with a font color code in its file `references/formatting.md`. Hard-coded inputs, meaning values typed directly into a cell, use blue font. Formulas use black font. Links that pull from other sheets use green font. Check cells, which test whether figures agree, are red if there is an error and green if balanced.

With the code applied, her typed growth assumption appears blue, the revenue calculated from it appears black, and a figure brought over from another tab appears green.